**Locking down a Claude apps gateway on publicly numbered internal space**

A self-hosted Claude apps gateway on an owned public IPv4 block, declared to Claude Code v2.1.268 or later through `gatewayInternalNetworks`, needs protection on the network side. Block outside access with firewall or load balancer rules, and have the gateway itself allow the same blocks through `access_control.allow_cidrs`. Watch for a load balancer or ingress in front: the gateway compares the frontend's address, not the developer's, with the allowed blocks unless a frontend that belongs in `listen.trusted_proxies` is listed there.